The question about AI agents has changed from "should we invest?" to "how do we scale what's working?" now that organizations are beyond proof of concept, one survey report concluded. Among its respondents, 93% of enterprises, 87% of mid-market companies and 79% of startups and SMBs (small and medium-sized businesses) expected their agent investment to bring measurable financial impact in the future, for a total of 88%. The conclusion and the figures come from the 2026 State of AI Agents Report.